List Connectors, `GET /v1/organizations/connectors`, is the endpoint of the Claude Connectors API that returns an organization's Connectors, the remote MCP servers it has added for its members. Results are ordered with the most recently added connector first, and a removed connector is left out. The response does not describe what each RBAC Role grants for a connector; the List Connector RBAC Roles endpoint holds that information. The API is in beta and open to Claude Enterprise organizations only.

```bash
curl https://api.anthropic.com/v1/organizations/connectors \
    -H 'anthropic-version: 2026-10-21' \
    -H 'anthropic-beta: ce-connectors-2026-09-16' \
    -H "Authorization: Bearer $ANTHROPIC_API_KEY"
```